The company newsletter guide of the internal-comms skill, in Anthropic's anthropics/skills repository, gives Claude three things to avoid. The first is "Overly granular team updates (save those for 3Ps)", where 3Ps is the guide's name for the place such updates belong. The other two are information relevant only to small groups and duplicate information that has already been communicated.